**CI costs of Claude Code GitLab CI/CD**

Claude Code for GitLab CI/CD, in beta, comes with two kinds of cost. The first is GitLab Runner time: Claude runs on your GitLab runners and consumes compute minutes, and your GitLab plan's runner billing has the details. The second is API cost: every Claude interaction consumes tokens according to prompt and response size, and token usage varies with task complexity and codebase size. Anthropic pricing covers the details of the API side.